Suppose a Claude Code session started in one place and later moved into a linked worktree. A copy of it begins at the earlier location and creates its own worktree for code changes, unless it edits in place. Because your branch remains checked out in your worktree, a copy continuing your work is instructed to branch from it; this applies when your worktree is on a branch. You see `runs in the origin tree` at the end of the confirmation from `/fork`, which creates background sessions for agent view (research preview).